# Help-desk reply: three prefill jobs, three different symptoms

Thanks for sending the logs. All three jobs call the Claude Messages API with a prefill, meaning an `assistant` message that you wrote and placed last in `messages` so that Claude continues from it. The causes differ.

**The job on Claude Sonnet 4.5 fails every time.** On Anthropic-operated platforms, that model is retired, and every request to a retired model fails whether or not it has a prefill. Partner-operated platforms follow their own retirement schedules.

**The job on Claude Opus 4.5 sometimes returns a 400 error.** Read the error's `message`, which states the cause. On Claude 4.5 and earlier models, two prefill mistakes produce that status. One is a prefill whose last character is whitespace, such as `Summary: ` with a space after the colon. The other is setting `output_config.format` in the same request.

**The third job, also on Claude Opus 4.5, succeeds but looks incomplete.** Two things are happening. The response contains just the continuation, so the opening words that you supplied never come back, and your code has to join the prefill to the `text` value. The missing `thinking` block is expected too. With a prefill present and `thinking.type` set to `enabled`, these models raise no error and handle the request as if thinking were off.

A prefill is a way to fix a reply's opening format or to skip a preamble, but it is available only on Claude 4.5 and earlier models that aren't retired where you run them. Claude Opus 4.5 is already deprecated on Anthropic-operated platforms, and the recommended replacements for it and for Claude Sonnet 4.5 refuse prefills. Plan to rewrite these requests when you change models.